For a request in which Claude should both write a script and execute it, no per-capability configuration is needed on the Claude API. A single tool entry, shown here with the Python SDK, covers it:

```python
client = anthropic.Anthropic()

response = client.messages.create(
    model="claude-opus-5-6",
    max_tokens=4096,
    messages=[{"role": "user", "content": "Write and run a script that prints the first 50 primes"}],
    tools=[{"type": "code_execution_20250825", "name": "code_execution"}],
)
```

File viewing, creation, and editing then happen through `text_editor_code_execution`, while shell commands go through `bash_code_execution`. Both come automatically with the code execution tool, which requires nothing beyond those two fields.